**As an admin, can I kill the refresh tokens that Claude Code saved from Entra browser sign-ins?**

Yes. When Claude Code signs in with the browser instead of the Entra broker, it can store a refresh token on the developer's computer. To stop those tokens from working, revoke the developers' sessions in Microsoft Entra. Expect effects beyond Claude Code: revoking also ends the developers' other Microsoft sign-ins, and Claude Desktop asks them to sign in again. Simply turning off **Allow Claude Code to sign in with the browser instead of the Entra broker** doesn't do this, because switching it off revokes nothing.